`text` blocks in a Claude Sonnet 5.6 structured outputs response aren't interchangeable: the JSON to parse is in the last one, and an earlier one can hold unfinished JSON. After parsing, look values up by key, since fields might not follow the order of your schema. Python and TypeScript code that calls `client.messages.parse()` should also catch parse errors, because that method can raise a JSON error.